# Which button to tap on the Claude Android widget

The Claude widget on an Android home screen has a chat button, a camera button and a microphone button. All three start a new chat with Claude. They differ in what happens as the chat opens, so the choice depends on what you want to give Claude first.

**You simply want a new conversation.** Tap the main chat button, the one carrying Claude's spark icon. A new conversation with Claude starts instantly.

**You want Claude to look at something in front of you.** Choose the camera button. It starts a new chat and opens your camera immediately, so you can capture an image and share it with Claude for analysis. A handwritten page or a chart on a whiteboard is the kind of thing this button suits.

**You would rather speak than type.** Use the microphone button, which starts a new chat and begins voice dictation. If you haven't granted voice permissions yet, you may need to do so at this point.

**You are watching your usage limit.** Picking one button over another does not keep an interaction from being counted. Anything started through the Claude Android widget counts toward your usage limit, whether it began with the chat, camera or microphone button.